**How to run a transaction through the Snowflake SQL API v2**

These steps follow the endpoint reference in the snowflake-api skill of Anthropic's claude-tag-plugins repository. In the SQL API, `BEGIN`, `COMMIT` and `ROLLBACK` work only inside a multi-statement request, which is a single `POST /api/v2/statements` carrying several `;`-separated statements. The same restriction covers `USE`, `ALTER SESSION`, session-variable assignment, and the creation of temporary tables or stages.

1. Join the statements with semicolons in the `statement` field. DDL, DML and SELECT can be mixed, and a temp table created in statement 1 is visible in statement 2.
2. Set the session parameter `MULTI_STATEMENT_COUNT` in `parameters`. Its default is `"1"`. Give it the number of statements, or `"0"` to accept any number.
3. Leave `bindings` out. In a single-statement request, that string-keyed object maps `"1"`, `"2"`, … to the `?` placeholders in order, but bindings are not supported in multi-statement requests.

```json
{
  "statement": "BEGIN; INSERT INTO MY_TABLE VALUES ('abc'); COMMIT",
  "warehouse": "MY_WH",
  "parameters": { "MULTI_STATEMENT_COUNT": "3" }
}
```

4. Read the handles from the `200` or `202` response. It holds a parent `statementHandle` and a `statementHandles[]` array with the child handles. For a request with two children, the shape is:

```json
{
  "statementHandle": "01b2...",
  "statementHandles": ["01b2-child1", "01b2-child2"]
}
```

5. Poll and fetch each child separately with `GET /api/v2/statements/{handle}`. A `GET` on the parent handle reports the status of each child but returns no data, so result rows have to come from the child handles.